**Walkthrough: The Parts of brand.ai's Platform and the Outcomes Reported for It**

Brand.ai's brand management platform combines Claude with two retrieval systems, which are components that bring relevant information to the model. Anthropic's case study of brand.ai names the parts without specifying a Claude model version. They can be followed through a simple illustration: a marketing team preparing a brief for an outside partner.

**The guidelines.** Brand.ai built the platform around Claude's context window, the amount of material the model can handle at one time. It lets Claude process a brand's entire guidelines at once.

**The insights.** The first retrieval system surfaces brand insights that are relevant to the work at hand, in this case the brief.

**The conversation.** The second retrieval system maintains context in conversations, such as the team's exchanges while it refines the brief. The two systems are designed to complement each other.

One customer has described results of this kind. David Corns, Chief Marketing Officer at Opendoor, said, "With Brand.AI, we can quickly align partners with our brand standards while driving sharper insights, faster briefs, and stronger ideas."

The case study reports these outcomes for the platform as a whole:

- Agency onboarding moved from a matter of months to a matter of days.
- Brand guideline creation and rollout took days where it had taken 24 months.
- One copywriter managed 600 pieces of content.
- Brand consistency was maintained across thousands of global touchpoints.